**Q: I assumed the tool in Anthropic's mcp-builder Python example lets API exceptions propagate. Doesn't it?**

It doesn't. In the guide's complete example (anthropics/skills repository), the tool body sits inside `try`, and failures come back as error strings:

```python
except Exception as e:
    return _handle_api_error(e)
```

The shared `_handle_api_error` helper picks the message:

- HTTP 404: "Error: Resource not found. Please check the ID is correct."
- HTTP 403: "Error: Permission denied. You don't have access to this resource."
- HTTP 429: "Error: Rate limit exceeded. Please wait before making more requests."
- Other `httpx.HTTPStatusError` cases: "Error: API request failed with status" plus the status code
- `httpx.TimeoutException`: "Error: Request timed out. Please try again."
- Anything else: "Error: Unexpected error occurred:" plus the exception's type name, from `type(e).__name__`